**Preventing a disputed amount from becoming a collections call**

Money held back from a vendor during a dispute can be forgotten until it turns into a collections call. To prevent that, Claude is instructed to leave the disputed balance showing in aging, where unpaid amounts are tracked by age, after an owner pays only part of a bill. The instruction is one of the steps for short pays and disputes in the ap-processor skill, which belongs to Anthropic's Small Business plugin.